Marisol, a site reliability engineer, notices unfamiliar spans (timed records of individual operations) in her tracing dashboard. They began when the team upgraded the Anthropic TypeScript Vertex SDK, although nobody wrote new instrumentation.

Version 0.21.0, released on 2026-10-14, added native support for OpenTelemetry tracing. If an app registers a global tracer provider, the upgraded SDK creates spans with it, and these are exported alongside the app's other traces. Requests also receive trace context headers from the global propagator. Marisol's service registers such a provider, which explains the new data.

She can keep the spans, or turn tracing off in one of two ways. The first passes an option to the client:

```ts
const client = new AnthropicVertex({ openTelemetry: false });
```

The second sets an environment variable:

```bash
ANTHROPIC_OPEN_TELEMETRY=false
```